**We have budget for AI at our retail chain and progress is still slow. What else does Anthropic say gets in the way?**

Anthropic's article on its Enterprise AI Transformation Guide for Retail names three obstacles beyond investment. First, technology stacks are fragmented across e-commerce, POS (point of sale), inventory and CRM (customer relationship management) systems that weren't designed to work together. Second, seasonal demand cycles make return on investment hard to model. Third, teams that understand both retail operations and AI capabilities are "hard to find and harder to keep." According to Anthropic, the organizations making progress have stopped treating these obstacles as reasons to wait.